Away from her desk, Ines, a site reliability engineer, looks at one of her Claude Code sessions in the Claude app and realizes its label says nothing about the outage it covers. She wonders whether fixing the label there will carry over to her terminal or whether she will have to rename it twice.

For a Remote Control session, once is enough. Renaming it from claude.ai or the Claude app makes Claude Code apply the same name in the CLI. This requires Claude Code v2.1.221 or later, so Ines should confirm that her installation is at least that version. A session named from claude.ai can be reopened with `claude --resume <name>` or `/resume <name>`.

Sessions can also be renamed in the desktop app, and a desktop-app session resumes in the desktop app.